**Azure portal walkthrough: from service principal to role assignment for Claude CMEK**

This procedure prepares a customer-managed encryption key (CMEK) in Azure Key Vault for Claude Platform or Claude Enterprise. Have your Anthropic organization ID at hand. It is the UUID without the `org_` prefix, shown on the Organization page of the Claude Console (platform.claude.com/settings/organization) and under **Organization settings > Organization and access** in claude.ai.

1. Open Cloud Shell from the portal's top navigation bar and create Anthropic's service principal. If it already exists, move on.

   ```bash
   az ad sp create --id 8635ae1a-3e5d-44e8-a4ed-e0f614466f87
   ```

2. Go to **Microsoft Entra ID > Enterprise applications**, clear the default application-type filter, and search for `anthropic-cmek-client-us` to confirm that it is there.

3. Switch Cloud Shell to Bash and create the key in a Premium vault. Write the organization ID in lowercase, and pick a key name that nothing else in the vault uses, since a reused name adds a new version to the existing key.

   ```bash
   az keyvault key create \
     --vault-name <your-vault-name> \
     --name <your-key-name> \
     --kty oct-HSM --size 256 \
     --ops wrapKey unwrapKey \
     --tags anthropic-org-<ORGANIZATION_UUID>=true
   ```

   The result is a 256-bit AES key that is restricted to wrapping and unwrapping and carries the organization tag.

4. Open the vault, select **Keys**, and open the new key. The role belongs on the key, not on the vault. On the key's **Access control (IAM)** tab, click **Add > Add role assignment**.

5. On the **Role** tab, select **Key Vault Crypto Service Encryption User** and click **Next**.

6. On the **Members** tab, click **Select members**, find `anthropic-cmek-client-us`, and click **Select**, then **Next**.

7. Click **Review + assign** on the tab of the same name.